Organization settings in Claude Enterprise is where the governance choices for customizations are applied. It holds the create-and-share settings for customizations such as skills and plugins, code execution (which skills require), projects sharing, and organization instructions. Organization instructions are a block of standing guidance included in members' conversations with Claude on the surfaces that support it.